**Letting people know how long an unfinished MCP record lasts**

People working through Claude should hear about a deadline before their unfinished record disappears. Consider an online store whose MCP (Model Context Protocol) server keeps each shopping cart for 24 hours and returns a `cart_id` as the handle, the ID used to find the cart later. For Claude to pass the 24-hour limit on to the shopper, the developer has to write it where Claude reads it. That place is the tool description of the tool that creates the cart and returns the handle.